**I want to see both failure styles of Claude's preserved-thinking check, the silent drop and the hard error. One tool or two?**

One tool covers both. After an earlier turn is edited, the reasoning that follows is either dropped or the request fails, and the probe's self-test can show each outcome:

```text
python3 shared/preserved-thinking-migration/drop_block_probe.py --self-test --model <the target model id> --yes
python3 shared/preserved-thinking-migration/drop_block_probe.py --self-test --model <the target model id> --yes --mode error
```

With the first command, the edited replay should report a dropped thinking block. The second adds `--mode error`, so expect the 400 instead. Use the id of the model your code targets, which must be one with preserved thinking, such as Claude Fable 5.2 or Claude Sonnet 5.5. Each run makes three billed requests, so use a test key.